**Q: How do I narrow the marketplace list to, say, just our org's GitHub-backed ones? And can I pull Anthropic's catalog the same way?**

List Plugin Marketplaces, in the Claude API's beta Plugins API for Claude Enterprise organizations, has two filters. `owner_type` takes `organization` for the organization's marketplaces or `user` for members' personal ones. `source` takes `manual` for marketplaces whose Plugins are uploaded, or `github`, `gitlab` or `public_git` for those synchronized from a Git repository.

```bash
curl "https://api.anthropic.com/v1/organizations/plugin_marketplaces?owner_type=organization&source=github" \
    -H 'anthropic-version: 2026-10-21' \
    -H "Authorization: Bearer $ANTHROPIC_API_KEY"
```

Anthropic's own catalog isn't reachable this way. Its source is called `directory`, and although that name is one of the `source` values, this endpoint never lists it.